Anthropic's Hume AI case study opens with headline metrics on usage and model choice. It reported that over 2 million minutes of AI voice conversations had been completed. It also reported that 36% of users chose Claude, a higher share than any external large language model (LLM) integrated with Hume's speech-language foundation model.